Samuel inherits an older Zoom app that arranges interview guests on a custom canvas. He needs to place a guest's video at a chosen spot, and he finds two similar-looking ways to say which guest he means.

The method in the Zoom Apps SDK Layers API is `drawParticipant`, which positions a participant's video feed on the canvas:

```typescript
drawParticipant(options: DrawParticipantOptions): Promise<GeneralMessageResponse>
```

It identifies the person by `participantUUID`, a string that is a meeting-specific participant identifier. The older `participantId` parameter is deprecated, and `participantUUID` is the one to use in its place. Samuel replaces the old parameter wherever the inherited code has it, so that an immersive call looks like this:

```javascript
await zoomSdk.drawParticipant({
  participantUUID: 'uuid-from-getMeetingParticipants',
  x: 40, y: 100,
  width: 580, height: 500,
  zIndex: 1,
  cutout: 'person'
});
```